Sixty transcripts are waiting, and Dele, who leads a customer support team, wants them boiled down into stored notes in one job with a report at the end. He wonders how to tell an agent to pace the work.

The memory_distill `work_request.md` prompt in Anthropic's claude-cookbooks repository, an example for Claude Managed Agents, covers both points. On the single job and the report, it says: "Run this as one workflow run and tell me what happened." On pacing, its last line is:

```
Work through the transcripts in groups of about 20, finishing each group before you start the next.
```

For Dele's sixty files, that means roughly three groups taken in order, with the second starting only after the first is finished. The size is approximate, since the prompt says "about 20." All the groups belong to the same workflow run.